**Producing `/var/run/secrets/anthropic.com/token`**

To have a SPIRE-issued JWT-SVID for the Claude API appear at `/var/run/secrets/anthropic.com/token`, the spiffe-helper sidecar needs the directory and the file name as separate settings, plus the audience `https://api.anthropic.com` and the SPIRE Agent socket path. The directory goes in `cert_dir`, the name in `jwt_svid_file_name`, the audience in `jwt_audience`, and the socket in `agent_address`, all within `helper.conf`:

```text
agent_address = "/run/spire/sockets/agent.sock"
# The JWT-SVID file is written under cert_dir
cert_dir      = "/var/run/secrets/anthropic.com"
daemon_mode   = true

jwt_svids = [{
    jwt_audience       = "https://api.anthropic.com"
    jwt_svid_file_name = "token"
}]
```